**How to run your first `/code-review` eval with `/eval-builder`**

These steps use the `/eval-builder` command in Claude Code (public beta, v2.1.346 or later, Claude subscription required) to test `/code-review` against bugs you already fixed.

1. **Prepare.** Work in a full clone of a Git repository whose history contains bug fixes or reverts. Use a session model other than Claude Opus 5, such as Claude Opus 5.5, since that model runs and scores the reviews. Native Windows also requires Git Bash.

2. **Start.** Open Claude Code in your terminal at the repository root and run:

   ```text
   /eval-builder
   ```

3. **Point Claude at your bugs.** Tell it where you record incidents, or have it rely on Git history alone. Claude finds up to three pull requests that introduced a bug, plus similar healthy ones with no known bug. Together they form the test set, the list of past pull requests that `/code-review` will run on.

4. **Verify, then save.** Confirm that each pull request introduced the bug attributed to it and that the description is right. Then tell Claude to save the set to `.claude/code-review/eval/`. Commit that folder if your team should share it.

5. **Look at the cost.** Before each run, Claude shows the number of reviews and the run's cost limit. Building the set and running the eval both count toward your usage, and your total can be higher than the limit shown.

6. **Approve the run.** The eval starts when you accept Claude's offer. By default, `/code-review` reviews every pull request three times at `high` effort, and the eval checks whether the known bugs are reported.

The next time you run `/eval-builder`, Claude reuses the saved set.